**Glossary: terms behind Claude Managed Agents sandboxes**

**Claude Managed Agents.** A Claude Platform feature in beta. Its beta header is `managed-agents-2026-04-01`. Three platforms carry it, each in beta: the Claude API, Claude Platform on AWS, and Claude Models on Google Cloud (Anthropic managed).

**`cloud` environment.** The environment type in which the agent works inside an isolated Linux container on Anthropic-managed infrastructure. Programming languages, databases and utilities are already there, so the agent can use them without installing anything.

**Self-hosted sandbox.** The alternative that runs on your own infrastructure. Its contents are whatever your worker provides. Neither the cloud software inventory nor the cloud specifications below describe it.

**Sandbox specifications.** The machine profile of a cloud sandbox:

| Property | Value |
| --- | --- |
| Operating system | Ubuntu 24.04 LTS |
| Architecture | x86_64, also called amd64 |
| Memory | Up to 8 GB |
| Disk space | Up to 10 GB |

The memory and disk figures are ceilings, so a workload has to fit beneath them.

**Network mode.** The setting that governs a cloud sandbox's network access. It takes one of two values, `unrestricted` or `limited`, and it is chosen on each environment. Two environments can therefore use different modes.

**Session.** A stateful resource in Managed Agents. A session's transcript stays stored until you delete it.

**Zero data retention (ZDR).** A data arrangement for which Managed Agents is not eligible. The single exception is self-hosted Managed Agents under Legacy ZDR.